**Getting a new token ahead of schedule**

*My customer's Linked billing access token has 25 minutes left, but I'd like a fresh one before launching their agent's sandbox. Possible with the Python sample?*

Pass `force=True`. Anthropic's sample for Claude Platform OAuth (beta) defines `refresh_connection(connection_id, *, force=False)`, which returns a tuple: the current access token and its expiry in Unix seconds. By default it hands back the stored token, with no refresh, while more than 10 minutes remain:

```python
REFRESH_MARGIN_SECONDS = 600

# inside refresh_connection()
if not force and tokens.expires_at - time.time() > REFRESH_MARGIN_SECONDS:
    return tokens.access_token, tokens.expires_at

# your call
access_token, expires_at = refresh_connection(connection_id, force=True)
```

For routine upkeep, call it from your schedule without `force`, more often than every 10 minutes per customer, so that a run always lands inside the margin.